**Advisor tool setup: Messages API and Managed Agents**

The advisor tool (beta) lets an executor model consult a higher-intelligence advisor model, and each Claude Platform product switches it on differently. A Messages API request lists a tool of type `advisor_20260301` in its `tools` array:

```json
{
  "type": "advisor_20260301",
  "name": "advisor",
  "model": "claude-opus-5-6"
}
```

Managed Agents takes another route: you set `advisor` in the agent's `multiagent` block. The `max_uses` and `max_tokens` options are not offered there.